Tomás administers his team's GitHub repository, and `main` already has classic branch protection. When he starts the server from the Sentry autofix quickstart in anthropics/claude-quickstarts, it exits right away.

At startup the server checks that an active GitHub ruleset requires a pull request for the branch named in `GITHUB_BASE_BRANCH`, and it exits if none does. The Managed Agents sandbox where the agent works can push. Without the ruleset, this command would skip human review, and Sentry would resolve the issue on the next release:

```bash
git push origin HEAD:main
```

His classic branch protection rule is not accepted, because it exempts repository admins by default and the token given to the quickstart is usually an admin's. Tomás needs an active ruleset on the base branch that requires a pull request, and then he can start the server again.